**Q: Need an allowlist of websites for a Claude Managed Agents agent. Which field, and where does it go?**

Use `allowed_domains` on the web tool's own entry in the `configs` array of `agent_toolset_20260401`, the built-in toolset. The tool can then reach only the hosts you list. The opposite setting, `blocked_domains`, names hosts the tool may never reach. Both work for `web_search` and `web_fetch`, and both take effect in any environment type, whatever the networking mode. Choose one of the two for each entry, because a single entry must never carry both lists.

```json
{
  "type": "agent_toolset_20260401",
  "default_config": { "permission_policy": { "type": "auto" } },
  "configs": [
    { "type": "web_search", "name": "web_search", "enabled": true, "allowed_domains": ["arxiv.org"] },
    { "type": "web_fetch", "name": "web_fetch", "enabled": true, "allowed_domains": ["arxiv.org"] }
  ]
}
```